**Q: Our team signs in to Claude Code through a Claude apps gateway. How can I tell which account I'm actually signed in as, and does logging out end things on the gateway side too?**

Claude Code 2.1.275 addressed both. It added the signed-in account to Claude apps gateway sign-in: when the gateway names the account, you confirm it before the credential is saved, and `/status` shows it afterward. That confirmation step applies only when the gateway names the account.

The same version updated `/logout` for gateway sign-ins so that it also ends the session on the gateway. This part is conditional as well: it works on gateways that advertise token revocation.